A small software team uses Claude in three places. The product manager works in Claude.ai, the engineers work in Claude Code, and a backend service calls the API. An engineer who has just written up the team's release-note conventions wonders whether he must keep three versions, one for each.

One version is enough if he packages the conventions as an Agent Skill, a folder with a SKILL.md file of instructions in Markdown. Anthropic states that the same skill runs across Claude.ai, Claude Code and the API without needing to be modified for each platform.

So the engineer writes the release-note skill once. The product manager, the engineers and the API-based service can all work from that identical folder, with no platform-specific edits to its contents.